**How to add a CLAUDE.md to a repository in Claude Code**

`CLAUDE.md` holds the project instructions that Claude Code loads at the start of every session. These steps create one, trim it and confirm that it works.

1. **Check for an `AGENTS.md` first.** If the repo has one, Claude is already reading it, but only until a `CLAUDE.md` or `CLAUDE.local.md` is added. To keep both in play, import `AGENTS.md` into the file you add.

2. **Generate a draft.** Run `/init`, which writes a starting `CLAUDE.md` from your codebase. Treat the result as something to cut down, because most of the remaining work is removing lines.

3. **Get suggestions for cuts.** Run `/doctor`. It points out material that Claude can already work out from the code.

4. **Audit the instructions.** Run `/doctor prompt-audit`. It flags three problems: instructions written for older models, instructions that point at files that no longer exist, and instructions that contradict each other.

5. **Separate your own preferences.** Anything that reflects your taste rather than the project's needs goes in `CLAUDE.local.md`. Add that file to `.gitignore` so that it stays out of the repo:

```text
CLAUDE.local.md
```

6. **Verify the load.** Open a new session, make sure Remote Control is off, and run `/context all`. The output includes a **Memory files** list, and `CLAUDE.md` should appear in it.

Step 1 applies even if you only want a personal file. Adding `CLAUDE.local.md` alone also ends the automatic reading of `AGENTS.md`, so the import belongs in whichever file you create.